The legacy usage and cost reports of Anthropic's Admin API consist of two endpoints:

```
GET https://api.anthropic.com/v1/organizations/usage_report/messages
GET https://api.anthropic.com/v1/organizations/cost_report
```

Both remain supported despite their legacy status. Neither has a method in the Anthropic SDKs, even though the SDKs otherwise expose the Admin API under `client.beta.organization`. A program that needs these particular reports has to send the requests as raw HTTP.